Picking up a Claude Code session from your computer on your phone involves one step on each device. On the computer, type `/remote-control` if the session is already running, or launch one with `claude remote-control`. On the phone, either choose the session from the list under **Code** in the Claude app (iOS or Android) or scan the QR code the terminal is able to show. This feature is called Remote Control, and it requires a claude.ai account.